FullEnrich, a plugin in the Claude marketplace for prospect search and contact enrichment, includes 9 guided skills. They cover prospecting, CSV enrichment, outreach, sequences, meeting prep, talent sourcing, lookalikes, org charts, and CRM orchestration. The CRM orchestration is optional and comes with a condition: it works through a CRM MCP (Model Context Protocol) connection that is connected separately from FullEnrich.